**Comparison: using the Zoom Plugin in Claude Code and in other agent tools**

The partner-built Zoom Plugin in the `anthropics/knowledge-work-plugins` GitHub repository addresses two audiences. Its `AGENTS.md` file, which exists so that agent tools on different platforms can discover the plugin when they look for that filename, gives each audience a separate usage note.

| | Claude Code | Other agent ecosystems |
|---|---|---|
| Advice in `AGENTS.md` | Install or load the directory as a plugin | Treat the `skills/` tree as the primary reusable asset |
| Unit being used | The plugin | The skills and their supporting references |

The difference is easier to follow with the directory layout in view. Five items make up the plugin:

- `.claude-plugin/plugin.json` is the Claude plugin manifest.
- `.mcp.json` holds the bundled Zoom MCP server definition.
- `skills/` contains every plugin skill along with supporting references.
- `README.md` is the overview written for users.
- `CONNECTORS.md` has notes on the bundled MCP connectors.

The manifest describes the directory as a Claude plugin, which fits the Claude Code route. The `skills/` folder, made of `SKILL.md` workflow files and reference material, is what other ecosystems are told to reuse.

Inside `skills/`, the contents have two roles regardless of the tool. Workflow skills are "the front door", in the words of `AGENTS.md`. The product-specific folders serve as supporting references.